**How to prepare for a CMEK setup**

Customer-managed encryption keys (CMEK) let Anthropic encrypt certain stored Claude data with a key that you hold in your own cloud. These steps come before and around the setup itself.

1. **Ask for the feature.** CMEK is optional. If your organization is eligible, your Anthropic account team is the contact for turning it on.

2. **Find the person with the right role.** The role differs by product:
   - Claude Platform: Organization Admin
   - Claude Platform on AWS: Admin
   - Claude Models on Google Cloud (Anthropic managed): Claude Admin (`roles/claude.admin`)
   - Claude Enterprise: Owner or Primary Owner

3. **Check coverage for your product.** The product determines which data your key encrypts, which data remains under Anthropic's key, and which features change or turn off. Learn this before setup, since it tells you what will behave differently afterward.

4. **Check retention on Claude Platform.** A Claude Platform workspace that has a key attached must retain data.

5. **Find out how far Access Transparency will reach.** Attaching a key can turn on Access Transparency, either for the whole organization or for one workspace.

6. **Add and attach the key.** Follow the setup for the service that holds your key. Claude Platform organizations can also do both the adding and the attaching through the Admin API.